The handset at a hotel's front desk is acting up at midnight, and Lena, the on-call support engineer, is at home. She would like her internal tool to restart it without anyone touching a cable. The Zoom Phone API has an operation for this, `rebootPhoneDevice`, which reboots a desk phone identified by its `deviceId`.

```
POST https://api.zoom.us/v2/phone/devices/{deviceId}/reboot
```

Two neighboring operations under the Phone Devices tag are useful in the same tool. `POST /phone/devices/sync` (`syncPhoneDevice`) syncs deskphones, and its path carries no device ID. `GET /phone/smartphones` (`ListSmartphones`) lists smartphones, and its path is separate from `/phone/devices`. All three appear in the Zoom Phone reference of the Zoom plugin in Anthropic's knowledge-work-plugins repository, which advises checking Zoom's API Hub operation page for exact scopes before implementation.